"Install Extension…" is the Claude Desktop control for installing a custom desktop extension, which is a local MCP (Model Context Protocol) server packaged as an .mcpb file. To reach it, the user opens Settings > Extensions, clicks "Advanced settings" and finds the Extension Developer section. Clicking "Install Extension…" lets the user select the .mcpb file, and prompts then guide the rest of the installation.